A head of litigation at a retailer has several non-courtroom developments to record on one case: the other side made a settlement offer, she now thinks a loss is more likely, the company switched law firms, and the budget went up.

The `matter-update` skill in the litigation-legal plugin of anthropics/claude-for-legal has an event type for each. Strategy covers a posture shift, a settlement offer made or received, or an authority update. Risk re-assessment applies when severity or likelihood changed. Stakeholder covers a new person looped in or a change of outside counsel. Administrative covers an engagement letter executed, a budget adjusted or a hold refreshed. So the offer is Strategy, her new view of likelihood is Risk re-assessment, the firm switch is Stakeholder, and the budget increase is Administrative.